# Decision Guide: Choosing Peaks and a Batch Key for PeakVI

PeakVI (`scvi.model.PEAKVI` in scvi-tools) is a deep generative model of scATAC-seq data that treats each peak as open or closed, handles batch effects, produces a latent representation for clustering and supports differential accessibility analysis. Two decisions come before the model is built. The options below are those of the PeakVI reference in the scvi-tools skill of Anthropic's Bio-Research plugin.

## Which peaks should be kept?

The reference notes that peak selection for ATAC is less established than feature selection for RNA-seq, and it lists three options.

**To rank by how often a peak is open,** keep the 50,000 most accessible peaks:

```python
peak_accessibility = np.array(adata.X.sum(axis=0)).flatten()
top_peaks = np.argsort(peak_accessibility)[-50000:]
adata = adata[:, top_peaks].copy()
```

**To favor clustering,** keep high-variance peaks, which the reference describes as the most informative for that purpose:

```python
from sklearn.feature_selection import VarianceThreshold

selector = VarianceThreshold(threshold=0.05)
selector.fit(adata.X)
adata = adata[:, selector.get_support()].copy()
```

**To focus on genes,** keep peaks inside promoter regions or gene bodies. This choice requires peak annotation.

## Is there one batch or several?

With multiple samples, add a batch column from `sample_id` or another appropriate column, and name it when registering the data:

```python
adata.obs['batch'] = adata.obs['sample_id']
scvi.model.PEAKVI.setup_anndata(adata, batch_key="batch")
```

With a single batch, leave `batch_key` out, because the argument is optional. In both cases `setup_anndata` runs before the model is created.